**What's the right parameter for "anything that's had activity since my last run" on Compliance API local sessions?**

Use `updated_at.gte` on `GET /v1/compliance/apps/sessions/local`, the Claude Enterprise endpoint for sessions run on users' machines. It matches sessions whose last inference call (the client's most recent Claude API call) is at or after the time you give, so it bounds by last activity rather than first. You can combine it with the `created_at` filters, and neither ordering nor pagination changes.

Allow for lag when polling. New sessions and messages show up after a short processing delay, typically within minutes, so a session that is absent right after it starts is not necessarily uncaptured.